A null-pointer error crashes the token handler of a mechanical-parts catalog, but only for some customers' Claude agents. The failing line reads the list of permissions the request asks for.

Those requests carry workload authorization grants, the short-lived JWTs that identify an agent in Claude Managed Agents and its organization (beta, available by request). In such a token request, the `scope` parameter might be absent, so the handler has to cover two cases. When `scope` is present, for example `tickets:read` (sent as `scope=tickets%3Aread`), the authorization server checks that the caller is allowed the scopes it names. When the parameter is missing, the server falls back to its own default scope and checks that the caller is allowed that one. If the check fails, the server returns a standard OAuth error such as `invalid_scope`.